The file `webhook-server.md` is an example in the rest-api skill of the Zoom plugin, which sits in the partner-built folder of Anthropic's knowledge-work-plugins GitHub repository. It describes what it calls a production-ready Express.js server for receiving Zoom webhook events. The server performs two checks: CRC (Challenge-Response Check) validation and HMAC signature verification. For comprehensive webhook documentation, the example sends readers to the plugin's webhooks skill.